**Q: Order of operations for an IdP switch on Claude or Claude Console?**

For an organization that already has single sign-on (SSO) configured, switch the identity provider (IdP) in this sequence:

1. Disable SCIM pushes from the current IdP (if applicable).
2. Switch the provisioning mode to "Invite only" (if applicable), about one hour after step 1.
3. Delete the SCIM directory (if applicable).
4. Delete the SSO connection, with Require SSO turned off first. This can't be undone.
5. Verify the deletion.
6. Set up the new IdP for SSO and provisioning.
7. Re-enable provisioning (if applicable).

Steps 1, 2, 3 and 7 are done only where they apply to your setup. SCIM is the sync through which an IdP manages users automatically. Under Centralized Management, parent Owners and Admins manage IdPs at admin.claude.com instead.